Install Messenger is a code-generating skill in the Intercom plugin for Claude Code. According to the plugin's listing in the Claude marketplace, it generates production-ready backend and frontend code that adds the Intercom chat widget, known as the Intercom Messenger, to an app. The listing says the generated integration comes with secure identity verification based on JWT (JSON Web Token).